**`log.yaml` entries in the internal-investigation skill**

The internal-investigation skill in Anthropic's claude-for-legal employment-legal plugin appends each surfaced item to the matter's `log.yaml` in a fixed shape. `date_of_event` holds when the event occurred, not when it was logged. The summary runs 2-5 sentences, and the quote field is filled only if significant. The privilege label states intended protection; the skill warns that marking does not create privilege.

```yaml
- entry_id: [auto-increment]
  entry_type: [interview / document / attorney-note / gap]
  date_of_event: "[date the event occurred — not when logged]"
  date_logged: "[ISO datetime]"
  source: "[witness name/role, or document filename/description]"
  source_type: [complainant / respondent / witness / document / attorney-note]
  issues: ["[which investigation issue(s) this entry relates to]"]
  significance: [high / medium / background]
  summary: "[what this entry adds to the record — 2-5 sentences]"
  quote: "[verbatim quote if significant — otherwise empty]"
  contradicts_entry: [entry_id or null]
  corroborates_entry: [entry_id or null]
  credibility_note: ""
  pull_criterion: "[which criterion triggered — for documents]"
  privilege: attorney-work-product
```